Multilingual handling is the success criterion that assesses whether Claude routes support tickets accurately in multiple languages. It is evaluated by measuring routing accuracy, the share of tickets assigned correctly on the first try, across the different languages. Results for non-primary languages are then compared with the primary language. The aim is a drop in accuracy of no more than 5–10 percent for the non-primary languages.